A warehouse supervisor has clicked the same approval button forty times this morning while Claude in Chrome fills in shift details on one website. He would like to say yes once for that site and let the work run.

In the **New permissions required** prompt, "Always allow actions on this site" does that. It grants ongoing permission for the website, so Claude can take multiple actions without asking each time.

The choice carries a warning: use it only for sites you completely trust, because Claude may take unintended actions across the website once it has this permission. Claude still asks before downloading a file, entering potentially sensitive information into a page, or granting authorizations. He can revoke the permission later in the extension settings. Claude in Chrome is offered on Pro, Max, Ultra, Team and Enterprise plans.